Marta runs a small print shop's order system and wants to send messages from it into a running Claude Code session and get answers back. She has a blank file and doesn't know what to import.

What she needs is a two-way Claude Code channel: an MCP server that pushes events into a session and offers Claude a tool for replying. Channels are in research preview, and Team and Enterprise organizations must explicitly enable them.

The complete two-way `webhook.ts` example is a TypeScript script run by Bun. Its first lines are:

```ts
#!/usr/bin/env bun
import { Server } from '@modelcontextprotocol/sdk/server/index.js'
import { StdioServerTransport } from '@modelcontextprotocol/sdk/server/stdio.js'
import { ListToolsRequestSchema, CallToolRequestSchema } from '@modelcontextprotocol/sdk/types.js'
```

`Server` builds the MCP server, `StdioServerTransport` connects it to Claude Code over stdio, and the two schemas from `types.js` are used to register the handlers that list and run the reply tool.